# Briefing: reading console output with `read_console` in the Claude Messages API

**Purpose.** `read_console` is a tool in the browser toolset of the Claude Messages API. It returns a tab's console output, meaning log entries, errors and warnings, with one line for each entry.

**Time window.** Two starting points bound the output. It consists of what has accumulated since the driver attached to the tab and since the last read.

**Warning about empty results.** For a tab that predates the attach, an empty result does not mean that there was no traffic.

**Choosing the tab.** The input type is `BrowserReadConsoleInput`, which accepts `tab_id`, an optional string or null. The value names the tab to act on, and the active tab is the default when the field is omitted. The following input, shown with a placeholder value, names a tab explicitly:

```json
{
  "tab_id": "<id of the tab to read>"
}
```

`BrowserNavigateInput`, used by the `navigate` tool, treats its `tab_id` field the same way, so a navigation and a later console read can each name a tab or each fall back to the active one.

**Who made the call.** A call is represented by a `BrowserReadConsoleToolUseBlock`, with `name: "read_console"` and `toolset_name: "browser"`. Its `caller` field has the type `ToolUseCaller` and tells which party invoked the tool: either the model directly, or a server tool acting on the model's behalf. The blocks of other browser tools, such as `BrowserNavigateToolUseBlock`, carry the same `caller` field.